`system:serviceaccount:inference:*` is a `subject_prefix` value that covers every Kubernetes service account in the namespace `inference`. In a federation rule for Claude API Workload Identity Federation (WIF), the final `*` is what makes the comparison against the token's `sub` claim a prefix match.

```json
"match": {
  "subject_prefix": "system:serviceaccount:inference:*",
  "audience": "https://api.anthropic.com"
}
```

The value is appropriate only when all service accounts in that namespace are meant to map to the same Anthropic service account.